A member of a Team or Enterprise plan who wants to know what terms cover their use of Claude should ask the organization's Primary Owner, who is designated to manage members' accounts and data. The terms in question come from the agreement that the organization has with Anthropic. That agreement is what governs a Claude for Work plan account.